Meta Ads Skills by PaidSync.ai is a plugin listed on the Claude marketplace for working with Facebook and Instagram ads. Its skills span seven jobs: auditing an ad account, spotting creative fatigue, finding audience overlap, checking the Meta pixel and Conversions API, building a campaign, reviewing budgets and bids, and handling lead ads. The plugin comes from PaidSync.ai, and its listing carries an "Add to Claude" link.